A help desk technician hears from a designer who is about to work from a new branch office. The designer asks whether the company limits Claude to certain network addresses and whether the branch is among them.

Get IP Allowlist, an endpoint in the Claude API beta reference, supplies both parts of the answer:

```
GET /v1/organizations/ip_allowlist
```

It retrieves the organization's IP allowlist, meaning its list of allowed IP ranges, and whether that allowlist is enforced. The technician reads both results, because what the list contains and whether it is enforced are separate matters. First she checks enforcement, and then she looks for the branch's range in the list. A `POST` to the same path is a different operation, Replace IP Allowlist, so she keeps to `GET` for this lookup.